Making analyst research more efficient and scalable was the goal of one asset management firm's work with Claude on Amazon Bedrock, as Anthropic described it in September 2023. The research in question aims to find the cause-and-effect linkages behind global markets. Analysts devote significant time to understanding hypotheses and systematically stress testing them, often in code, and they build charts and tables for testing ideas, synthesizing findings and sharing results. The firm was Bridgewater Associates.